A landscaper has only his accounting software and calendar connected. Some mornings he has time to read, and on others he is about to phone a supplier. The business-pulse skill in Anthropic's small-business plugin fits both days. It tells Claude to compose the pulse, its one-page business brief, with the exact template in `reference/output_template.md`. Claude includes only sections where real data exists and omits the headers for connectors that weren't available, so the landscaper sees no pipeline header for a HubSpot account he never connected. Depth adapts to how he asks: a casual "how are we doing" gets a fuller report, and "quick snapshot before a call" gets a tighter one.